On a wiki page for a moving company's inventory assistant, someone wrote: "Everything in our bucket is locked by the key we gave Anthropic." A new engineer, tracing which key guards which objects, suspects the sentence is too broad.

It is. The workspace uses customer-owned storage on Claude Platform together with a customer-managed key (CMEK), the key held in the company's key management service and attached to the workspace. The bucket has a separate key of its own, and coverage depends on the type of data.

Transcripts and Safety Cases in the bucket are encrypted only by the bucket's key; the customer-managed key isn't applied to them there. Sealed Safety Data gets both: Anthropic encrypts the content under the customer-managed key before writing it, and the storage service encrypts the stored object again under the bucket's key. The wiki line needs one row per data type.